**`AgentToolCompletedOutput`**

`AgentToolCompletedOutput` is the published SDK type for the Agent tool's structured result in the Claude Agent SDK for TypeScript. It arrived in version 0.3.207, and it matches the emitted object exactly. TypeScript code that processes the Agent tool's structured result can rely on this type to describe the object it receives.